**Writing a parser. Shape of a Claude citation that points at my own text blocks?**

A document whose `source` type is `content` is a custom content document, and the Claude Messages API returns citations to it with the type `content_block_location`:

```json
{
  "type": "content_block_location",
  "cited_text": "These are important findings.",
  "document_index": 2,
  "document_title": "Custom Content Document",
  "start_block_index": 0,
  "end_block_index": 1
}
```

Besides `type`, there are five fields to read. `cited_text` contains the quoted passage. `document_index` and `document_title` tell you which document it came from. `start_block_index` and `end_block_index` locate the cited range within the list of blocks you sent, with the start counted from 0 and the end exclusive.